"Enforcement lives in the harness" is the safety principle of Anthropic's "A guide to the anatomy of effective commerce agents" (September 2, 2026). The harness is the code that runs around the model. The guide holds that the prompt is where safe behavior starts but cannot be where it is enforced, because commerce failures are financial and often irreversible, and a prompt rule is one injection or one bad sample away from being skipped. Its safety rules are enforced in code on both the consumer and the merchant agent, and defined once so every runtime shares them.